**Q: How do I see who signed up for my Zoom event and who attended a given session? I have no idea what the permission is called.**

Look for the registrants scopes. Among Zoom's classic OAuth scopes, the named permissions an app is granted, `zoom_events_registrants:read` and `zoom_events_registrants:read:admin` are both described as "View event registrants information". The Zoom plugin in Anthropic's knowledge-work-plugins repository associates two Zoom Events APIs with each of them in its classic scopes reference: List registrants and List session attendees. The second one is easy to look for in the wrong place, since List session attendees sits under the registrants scopes and isn't among the APIs listed for `zoom_events_sessions:read`.